**Q: I run several XO Medtech campaigns and keep losing track of them. Am I right that the Claude plugin can give me a status on all of them at once, not only one?**

Yes. The `campaign-health-check` skill in the XO Medtech plugin for Claude summarizes how a single XO Medtech campaign is doing, or how all of them are doing. Its summary covers four things: outreach progress, what is overdue, who replied and what to do next.

The skill is meant for requests such as a campaign status. You could ask about one campaign when you want to see who replied there, or ask about all of your campaigns when you want to find what is overdue across them.